An OAuth app in Claude Platform OAuth (beta) is a product's registration with Anthropic. An Admin of the developer's Claude organization creates it in the Claude Console, and the app gives the product a client ID. Customers meet the app on Claude's approval page, which shows them its name, its logo, and what it asks for.